Should the model go and fetch tractor maintenance bulletins, or should the app simply hand them over? A farm equipment dealer's developer faces that choice. His backend queries a third-party search vendor as soon as a mechanic types, and it stores results for repeat questions.

The bulletins are already in hand, so they belong in the user message as top-level `search_result` blocks, the Messages API content type that makes your text citable once `"citations": {"enabled": true}` is set. This method suits content pre-fetched from your own search infrastructure, results cached from previous queries, and content from external search services.

The alternative is returning `search_result` blocks from a custom tool, which fits when content should be fetched at runtime. Both methods can be mixed in one Messages API conversation. Managed Agents supports only the tool-result method.